**Do I have to ship `claude-lock.json` with my app so it can look up its Claude Managed Agents IDs at startup?**

No, the running app should not depend on the lockfile. `claude-lock.json` is where `ant apply` records the IDs of the resources it created from your files. Copy the IDs your runtime needs into the app's own config or env vars once: the agent ID, the environment ID and, for a scheduled agent, the deployment ID. The lookup has this form:

```
resources["./agents/<name>.md"].id
```

The keys under `resources` are the paths that the `ant apply` plan printed, so use those exact paths. From then on the app loads the IDs from config or env. The lockfile stays beside the definition files, since `ant apply` creates duplicates without it.